**Q: To drop one panelist from a Zoom webinar, I send DELETE to `/webinars/{webinarId}/panelists`, yes?**

No, that request removes all of the webinar's panelists. In the Zoom Meetings API, `DELETE /webinars/{webinarId}/panelists` is the operation `webinarPanelistsDelete`, summarized as "Remove all panelists". To remove only one, add the panelist's ID to the path:

```
DELETE /webinars/{webinarId}/panelists/{panelistId}
```

That operation is `webinarPanelistDelete`, whose ID differs from the remove-all operation by a single letter. The Zoom plugin's reference in Anthropic's knowledge-work-plugins repository lists two more operations on `/webinars/{webinarId}/panelists`: GET lists the panelists (`webinarPanelists`), and POST adds panelists (`webinarPanelistCreate`).